On github.com or a GitHub Enterprise host, Claude Code links an `owner/repo#123` issue reference to this address:

```
https://<host>/owner/repo/issues/123
```

Here `<host>` is the host of the repository that Claude Code identifies from your git remote. One pattern covers both github.com and GitHub Enterprise. The reference is clickable in an interactive session as long as your terminal supports hyperlinks.